**What `GET /v1/organizations/me` tells you about a key**

`GET /v1/organizations/me` is the Claude API endpoint that shows which organization an API key belongs to. Authenticate the request with the key you want to check. The response reports that key's organization through an `id` field, which holds the organization's ID, and a `name` field, which holds its name.

```bash
curl https://api.anthropic.com/v1/organizations/me \
    -H 'anthropic-version: 2026-10-21' \
    -H "Authorization: Bearer $ANTHROPIC_API_KEY"
```